Coaches at a swimming club pick an age group from a dropdown, and the graphs on their results page redraw to match. The volunteer who maintains the page is reading its JavaScript and wants to know which call should refresh a chart each time someone changes the selection.

Anthropic's build-dashboard skill, found in the data plugin of the knowledge-work-plugins repository, answers this in its chart performance guidelines for Chart.js, the charting library those guidelines refer to. For updates triggered by a filter, the skill advises this call:

```javascript
Chart.update('none')
```

It is used instead of the version with no argument:

```javascript
Chart.update()
```

The only difference in the code is the `'none'` argument. The guideline is specific to filter-triggered updates, so it covers the volunteer's dropdown, and the skill lists it as a way to keep charts performing well in an interactive HTML dashboard.